**Does a `github_token_import` entry mean the token is now in use?**

*I assumed every one of these was a successful import.*

Not necessarily, because the activity records an attempt. In the Claude Compliance API feed (`GET /v1/compliance/activities`), `github_token_import` (object `GitHubTokenImport`) appears when a user tries to import a personal GitHub access token for use with Claude Code. Check the required `result` field to learn how it ended: the token was imported, rejected, or the import failed. A successful import carries the value `"imported"`. A second required field, `source`, is a string describing how the token was imported.